**`allowed_bots`, `scan_drafts` and `dangerously_scan_external_branches`**

`allowed_bots`, an input of the Claude Security GitHub Action, lists the apps and bots whose events may start a scan, separated by commas. It has no default, and the job fails for any other app. Anyone whose text can make a listed app push can steer a scan, so name only apps you trust, and never `*`. Two related inputs default to `false`: `scan_drafts`, which when `true` has draft pull requests scanned, and `dangerously_scan_external_branches`, which when `true` lets the job go on for an external branch.